The hostname was right all along at a theater company; only the identifier was pasted from the wrong page. The developer who links Claude to the costume catalog figures that a one-line edit and a redeploy will do.

More is required, because this Claude Enterprise MCP tunnel uses a server certificate that the setup component issues. Setup stores the tunnel domain and ID at its first run, and with this certificate type the stored domain must be removed and setup run again, even if only the ID is wrong. Setup needs no valid setup token unless the developer got one for the correct tunnel. Should setup fail, he corrects the setup error and repeats the command, or the sync when Argo CD is used. A research preview tunnel in claude.ai follows these steps only on release 3.0.0 or later.